**Q: My laptop still has JDK 21. Is that enough to follow the Claude API quickstart for Java, and where does the source file go?**

It isn't enough: the Java quickstart calls for JDK 25 or later. You also need a build tool available on your `PATH`, and either Gradle or Maven will do.

Create the project directory together with its Java source directory:

```bash
mkdir -p claude-quickstart/src/main/java && cd claude-quickstart
```

Save the program as `QuickStart.java` in the Java source directory, which is usually `src/main/java/`. The quickstart's build files, which add the Anthropic Java SDK, also target 25. Gradle's `build.gradle.kts` sets `languageVersion = JavaLanguageVersion.of(25)`, and Maven's `pom.xml` sets `<maven.compiler.release>25</maven.compiler.release>`.